**A cut-off response leads straight to the next one**

The agent begins a response that starts scripts, the response is cut off, and the agent carries on at once. A script that fails to start has the same effect. Had the response finished and done nothing but start scripts, or used no tool at all, the agent would have held until script output, a script's end, or a message came; a call turning into an MCP Task can release it too. These are the waiting rules of async tools, a Claude Managed Agents beta feature.